**How do I allow the forward proxy in the MCP tunnel chart's egress policy without dropping connections?**

*We use the Helm chart's egress policy for our Claude Enterprise MCP tunnel. Can I just repoint `anthropic` at the proxy?*

On a new install, yes. Put the forward proxy's IP ranges and port in `networkPolicy.egress.anthropic`:

```yaml
networkPolicy:
  egress:
    enabled: true
    anthropic: {port: 3128, cidrs: [10.20.0.15/32]}
```

A running stack needs a different order, because a new `anthropic` value can cut the connections of the old pods. Keep `anthropic` as it is until a second egress policy change, and for now add the forward proxy as an entry under `networkPolicy.egress.mcpServers`, such as `{cidr: 10.20.0.15/32, port: 3128}`.